Autocomplete offers two general-sounding classes to a PHP developer who is adding Claude-written synopses to a comic-book shop's catalogue: `APIException` and `APIStatusException`. A colleague who works in Java insists there should be only one.

Both are right about their own language. The Anthropic SDKs list these base exception classes for Claude API errors:

| SDK | Base classes |
|---|---|
| Python, Ruby | `APIError`, `APIStatusError` |
| PHP | `APIException`, `APIStatusException` |
| TypeScript | `APIError` |
| Java | `AnthropicServiceException` |
| C# | `AnthropicApiException` |

Where two bases exist, the one with `Status` in its name is the fallback for HTTP errors. The PHP developer therefore catches `NotFoundException`, then `RateLimitException`, then `APIStatusException`, all from the `Anthropic\Core\Exceptions` namespace. TypeScript developers should not look for `APIStatusError`, since that SDK lists only `APIError` as its base.